During long refactoring sessions, Gabriel, a backend engineer at a payments startup, likes to see at a glance how full Claude Code's context window is. He maintains his own status line and wanted simple figures to show in it.

Claude Code 2.1.6 added two fields to the status line input, the data supplied to the status line, for easier context window display:

```
context_window.used_percentage
context_window.remaining_percentage
```

The first gives the used share of the context window as a percentage, and the second gives the remaining share. Gabriel could read either field from the status line input and display it, choosing `context_window.used_percentage` to watch the window fill or `context_window.remaining_percentage` to see how much room was left.